Targeting a specific workspace during an OIDC (OpenID Connect) federation token exchange became possible in Anthropic's command-line tool on 2026-05-05, with `ant` CLI 1.6.0. The release before it had brought three authentication features to the client: auth profiles, interactive OAuth and Workload Identity Federation. Those three shipped as version 1.5.0, dated 2026-05-04.